Keys first, connectors second, the tunnel itself last: an Owner cuts off a leaked research preview MCP tunnel in claude.ai in that sequence. Every active Tunnels API key is revoked from the **Tunnels** page, through **Manage keys** under **Tunnels API**. Every custom connector pointing at the tunnel domain is removed in **Organization settings > Connectors**. The tunnel is then archived, which can't be undone. This sequence applies after any leak when the tunnel's banner reads "This is a beta tunnel."